**Four misconceptions about Inference hooks in Claude Enterprise**

Inference hooks route governed prompts through an organization's AI security server (an HTTPS service that the organization or its security vendor runs) for a verdict before the model runs. These mistaken beliefs lead to faulty plans.

**"Hooks only look at prompts."** The real-time allow or deny decision applies to two categories: governed requests, which are the inference requests behind a user's conversation or session, and files covered by a file check. Organizations with **Validate tool calls** on also receive `tool_call` events before the tool calls in Claude's response run.

**"Turning on Check files means every upload is inspected."** File checks are in beta and apply to files that members upload on claude.ai. They cover only some of those uploads, and they miss other ways that content reaches Claude. Their reach is narrower than prompt checks, which span all Claude products in the organization. Prompt checks have a gap of their own: they receive no raw file or image bytes, so image-only content such as a screenshot of a document is not inspected.

**"A deployed server is all it takes."** Configuration includes allowing Inference hooks for the organization as well as setting up the server. Only the Owner and Primary owner roles hold the `organization:manage` permission that this requires.

**"The Compliance API delivers data to our server the same way."** Its traffic runs in the opposite direction. With the Compliance API, the organization is the client: it calls Anthropic's API after the fact and retrieves data for audit and export. With Inference hooks, Anthropic sends the request and the organization's server replies.